**When an individually set repository changes its review timing in Claude Code Review**

Picture a repository set on its own to **Manual (@claude review)** and another switched off on its own row. An admin then selects **After every push** for the GitHub organization that holds both. The first repository moves to **After every push**, while the second remains off. This happens on every such change, not only the first one. The behavior comes from the organization-level **Review runs** setting in Claude Code Review's **Repositories** table, which replaces individual choices except for repositories turned off on their own rows.